# Review comments on a draft summary of Claude Science desktop app data handling

The draft below describes the Claude Science desktop app for an Enterprise organization. Standalone access ended on January 8, 2027 for Enterprise (December 16, 2026 for other plans), and Claude Science is now in Claude. Each quoted line needs a correction.

> "Claude Code zero data retention extends to Claude Science."

Remove this. A Claude Code zero-data-retention arrangement applies to Claude Code sessions only, and the Claude Science desktop app has no zero data retention option.

> "All model-call logs are deleted on one fixed schedule."

Model-call logs, the requests Anthropic keeps each time Claude responds, follow the commercial data retention policy. It allows longer retention when automated trust and safety systems flag content or the law requires it. Add that for Team and Enterprise organizations the data is processed under the Data Processing Addendum and is encrypted in transit and at rest.

> "Compliance API transcripts expire along with the logs."

These read-only session transcripts (Enterprise with the Compliance API enabled, coverage in beta) use the organization's own retention period, 6 years unless changed. Where customer-managed encryption keys are in use, they're encrypted under the organization's key.

> "Nobody at Anthropic ever sees retained content."

That is too strong. Reviewing logs, published skills, or transcripts takes a specific reason, for example safety-flagged content, a security incident, or a legal obligation. Access is role-restricted and logged, and reviewed content isn't used to train Claude models. Feedback members choose to send is treated separately.

> "The Business Associate Agreement covers the app."

It doesn't. State that protected health information must be kept out of Claude Science.